# Troubleshooting: a mod does not load in Claude Code under `sec-default`

These cases apply where Claude Code's built-in `sec-default` mod is seated and its `allowManagedModsOnly` option may be limiting mods to the organization's own and the built-in ones.

**Confirming the cause.** The debug log carries this line:

```
mods are limited to your organization's by policy (allowManagedModsOnly); <plugin> was not loaded
```

`/plugin` shows `hooks module left out by cc-plugin-sec-default`, and so does the screen where the session hot-reloads the mod's folder or the mod was running. A plain `-p` run writes both lines to the debug log alone, and the mod is still not loaded.

**Setting the option to `false` in my own settings changed nothing.** The plugin reads it only through `$.settings.read({ source: "policy" })`. An entry in a person's, a project's or a `--settings` file neither enables nor disables it. A host using `--managed-settings` can enable it but cannot disable it.

**Renaming my mod after the organization's did not help.** The decision uses the tier the CLI pins on the module, and a person's copy stays in the `user` tier, the tier of personally installed plugins, whatever name it carries.

**An organization plugin lost its module.** If no list seats it, it is in the `user` tier too. It keeps its command hooks.

**The policy could not be read.** The option fails closed. When the read of managed settings is refused or the plugin's hook fails, its `.catch` keeps the module out with the same line and names the failure in the debug log. A plugin that uses nothing still passes, unless it is in a dev-mods folder.

**The option is set but mods still load.** Without `sec-default` seated there is no such rule, and where managed settings define `prependPlugins`, the list must name the plugin.